**Do I need a smartwatch for Claude to analyze my health data on Android, or is the phone enough?**

It depends on the data you're asking about. Claude for Android reads from Health Connect, Android's central store for health and fitness information, and some data types require a compatible wearable device such as a Fitbit or a Samsung Galaxy Watch. If certain measurements are missing while others show up, the lack of a compatible wearable is one possible reason. The health feature itself is in beta on Pro, Max and Ultra plans, is limited to users in the US, and needs Android 14 or later.